**Troubleshooting: a Claude Tag Detach Bundle request does not succeed**

This entry covers Detach Bundle, the beta Claude API endpoint at `DELETE /v1/organizations/claude_tag/bundles/{bundle_id}/targets/{target_id}`, which detaches a Claude Tag Bundle from a Slack channel or workspace.

*The response is HTTP 404.* Check whether this detach has already been carried out, perhaps by an earlier run of the same script. Detaching a Bundle Target a second time produces a 404.

*The response is HTTP 403.* The status alone does not identify the cause, because all four error codes specific to this endpoint share it. Open the response body and read `error.details.error_code`, which holds one of these values when the error is specific to the endpoint:

- `api_key_scope_missing`
- `claude_tag_writes_not_enabled`
- `compliance_configuration_restricted`
- `organization_level_scoped_api_key_required`

*The failure matches none of those codes.* Detach Bundle, like any method in the Claude API, can also return the general HTTP errors.

*It is unclear whether the last path segment is right.* Look at how the `target_id` value begins. The correct value is the Bundle Target's identifier, a string with the prefix `btgt_`. An identifier for the Slack channel or the Slack workspace is never valid in that position. To get the right one, use the value that Attach Bundle returned, or call List Bundle Targets, since both endpoints return it.